**Why not just allow anyone with our company email address?**

*We sign in with Google. Matching on `email` seems like the obvious way to restrict our self-hosted Claude Managed Agents server to employees.*

Don't match on `email`: a personal account can have a company address. Google uses one issuer URL for all its customers, so your `roles` entries are what keep outsiders out, and they need a claim whose values only your callers hold.

Google's tokens have no groups, so set `groups_claim` in the issuer entry to `sub` and list each value in quotes, with no wildcards:

```yaml
groups_claim: sub
roles:
  - group: "<caller's sub value>"
    role: user
```

For GitHub Actions, which also shares an issuer URL, use a claim such as `repository_owner_id`.